**Why a diagnosis skill exists: breakdown-diagnosis in Claude for Manufacturing**

Claude for Manufacturing is a plugin in Anthropic's GitHub repository anthropics/claude-plugins-official. It holds twelve skills for plant work, which includes quoting make-to-order jobs, writing nonconformances and 8Ds, diagnosing breakdowns and reporting the morning numbers. Its README describes it as a reference implementation: it is not actively maintained or monitored, it does not accept contributions, and it is provided AS IS, without warranty.

One of the twelve skills, breakdown-diagnosis, rests on a claim about where downtime goes. Plants measure recovery with MTTR, or mean time to repair. The skill's premise is that the largest component of MTTR is usually not the repair but working out what is wrong. It adds that the technician has five sources of evidence available and time to assemble none of them, and it presents itself as filling that gap.

When a machine goes down, the skill has Claude do the assembling. Claude is told to read the sensor window before the failure, the asset's maintenance history with the free-text close-out notes that technicians actually wrote, photos of what the technicians can see, and the manufacturer's troubleshooting tree. From that material it ranks the likely causes.

Each candidate in the ranking carries four things: the evidence that supports it, the specific prior work orders behind it, the fix to expect, and the cheapest test that would tell it apart from the other candidates. The output of the skill is always a draft, and the technician is the one who applies it.